**I got sidetracked making charts with Claude in Excel, and now I can't quite remember the problems it listed at the start. Do I have to start over?**

No. Claude in Excel carries context through the conversation, so it remembers what it flagged earlier. You don't need to explain the issues again, and the model doesn't need to be re-read. Even a vague reference works. In the Claude Academy tutorial on an ASC 606 revenue model, the accountant adds a status column and a waterfall chart, and then returns to the open items with this prompt:

```
Let's go back to the issues you identified—a missing journal entry and one other I think?
```

Claude picks up those earlier findings from the same conversation.